**Letting the model reason before it answers**

Hana builds a maths tutoring service in Python. Her prompts ask Claude to work through a problem first, and her code then cuts that working out of the reply with string matching. She wonders when the SDK began to support this kind of reasoning directly.

The feature is called thinking. The Anthropic Python SDK added support for it in version 0.47.0 (2025-02-24), the same release that added Claude 3.7. Her lockfile shows 0.46.0, one release too early, so she has to move to at least 0.47.0 before she can try thinking.

Two client changes came in that release as well. It added more status exceptions, which is worth knowing when she reviews her error handling after the upgrade, and it allowed passing `NotGiven` for the request body.